AI Fluency for Scientists (beta), a Claude Academy course, distinguishes chatting with an AI from working agentically. In a chat the user directs every step, so the AI saves time only while the user is there. Working agentically means handing over a whole workflow and knowing whether the result can be trusted. The course's lessons on this topic lead to a tested skill and an agent that reports on the learner's field every week.